**My script wants the latest event from the Claude Compliance API's Activity Feed. First item or last? Also, some rows have identical timestamps. Is their order random?**

Take the first item. The Activity Feed, the Compliance API's record of who did what and when in your organization, returns activities newest first. The most recent event sits at the top, and older ones follow it.

Rows with identical timestamps are not left in random order. When two activities carry the same `created_at` value, the activity ID decides which comes first. The ordering therefore rests on two things: `created_at` as the primary sort, and the activity ID whenever `created_at` values tie.